# Comparison: The First Quarter and the First Year Under Skill 9

Skill 9 (Meta-Framework) belongs to the scientific-problem-selection skill in Anthropic's bio-research plugin, published in the knowledge-work-plugins GitHub repository. After a researcher finishes planning with Skills 1-8, it gives separate advice for the first quarter and the first year. Both rely on living documents, the planning files meant for ongoing use, such as the decision tree and the risk matrix.

| Aspect | This quarter | This year |
|---|---|---|
| The project | Begin execution | Execute the planned project |
| Living documents | Start execution with them; update the decision tree monthly and review the risk assessment quarterly | Keep them updated |
| Trouble | Log adversities and the responses to them | Use the frameworks when stuck |
| The process itself | Not listed | Evaluate it and refine it |

The quarter's advice sets a rhythm with fixed intervals: one month for the decision tree from Skill 5, and one quarter for the risk assessment from Skill 2. The year's advice names no intervals, and it adds a review of the planning method as well as the work on the project.

Both horizons follow from positions that the Meta-Framework states about research. It holds that "The highest-leverage work in science is choosing the right problem" and that the investment in systematic planning pays dividends for years. It ranks one outcome above the documents it produces: the researcher's confidence that they are working on a well-chosen problem with rigorous planning behind it.